Stateless operation, per-request metadata, request association and the move away from legacy initialization and transport-session models are message-flow matters that span the whole Model Context Protocol (MCP). Bindings need them addressed in order to scale and interoperate. The charter's term for this set of concerns is Transport-Adjacent Protocol Architecture, and the group that covers it is the MCP Transports Working Group.